At quarter-end, a fund accountant's books do not tie out, and he has a large workbook full of pass and fail cells. He wants to know how bad the mismatch is and where it is concentrated.

The tres-report-analyzer skill, part of the TRES Finance plugin for Claude Code, treats Ledger Reconciliation, Asset Roll Forward and Cost Basis Roll Forward exports as reconciliation reports. For these it has Claude look at four things: how many of the check columns pass versus fail, which assets or wallets have the largest discrepancies, the total slippage or gap amount, and patterns such as the same wallet, asset or platform recurring.

After he uploads his Ledger Reconciliation XLSX and asks for a review, failed checks and large discrepancies appear at the top of the summary as red flags, giving him a starting point.